Near the end of the month, Aisha opens a pull request and gets a comment from Claude in place of the usual review. Her manager is puzzled, because the usage page still shows a little money remaining.

Claude Code Review skips reviews when any of three things runs out: the monthly spend limit set for the Claude Code Review service, the organization's overall monthly spend limit for usage credits, or the organization's balance of usage credits. It also skips once what's left is less than the expected cost of one review, which explains how a skip can happen with a small amount still showing. In all these cases developers see a comment on the pull request. Her manager should check all three at claude.ai/admin-settings/usage to find which one is short.